**The author pushed commits, but my Claude Code plugin didn't change**

New commits reach your disk only when they alter the version that Claude Code computes for the plugin. If that computed value is the same as before, the cached files are kept, although a user-started update may still retry an unfinished install of the plugin's Node.js dependencies in the same copy. You can recognize this situation by the output of `claude plugin update`:

```text
<name> is already at the latest version (<version>).
```